**The continue request of a message thread**

A continue request extends a message thread (beta), a conversation that the Claude Messages API holds briefly on the server. Its `messages` contain only the messages added since the previous response, and its `thread` field names that response:

```json
"thread": {"type": "continue", "previous_message_id": "<previous response id>"}
```

Omit both `system` and `tools`. Including either one returns a 400, and that is true even when the value is `null`. The beta header `message-threads-2026-08-12` is still required.